System prompt and tool changes can be made at the moment of switching when Messages API code migrates to Claude Sonnet 5.6 from Claude Sonnet 5, Sonnet 4.6, Sonnet 4.5, Sonnet 4 or Haiku 4.5. One condition adds a step. If a conversation already holds blocks from a model with preserved thinking, also drop the blocks that fail the prefix check, the API's test that nothing before a returned thinking block has changed.